**How an MCP client knows its task input arrived**

Once a client has submitted answers for a waiting Task through `tasks/input_response`, the server should confirm receipt with a JSON-RPC response. With the input in hand, it can go on to complete the task, whose status becomes working again. SEP-2322, the Model Context Protocol proposal on Multi Round-Trip Requests dated 2026-02-03, names two forms of confirmation. Successful receipt yields a `JSONRPCResultResponse` whose `_meta` holds the `taskId` under `io.modelcontextprotocol/related-task`, and a failure yields a `JSONRPCErrorResponse`. This finalized proposal does not track later protocol changes, which are in the current specification and its changelog.